Dead links keep piling up in an internal bookmark page at a landscaping company. The page lists colleagues' Claude projects and published artifacts, and removes an entry only when it sees a matching deletion event. Many entries point to content that is gone, yet no such event ever came.

The Compliance API Activity Feed does not log every removal. When the organization's retention policy deletes a chat, project, or published artifact, it records no `claude_chat_deleted`, `claude_project_deleted`, or `claude_published_artifact_deleted` activity. The absence of a `*_deleted` activity therefore cannot be taken as evidence that the content still exists.

What the feed does show is an admin changing the policy itself. That appears as a `claude_organization_settings_updated` activity containing a `data_retention_periods` update. The bookmark page needs some check other than deletion events before treating an entry as live.